**`examples/` in the `zoom-oauth` skill**

Inside the partner-built Zoom plugin in Anthropic's knowledge-work-plugins repository, the `zoom-oauth` skill's `examples/` folder contains seven files of complete working code. Two are minimal examples: `s2s-oauth-basic.md` for Server-to-Server (S2S) OAuth and `user-oauth-basic.md` for User OAuth. Two are production patterns: `s2s-oauth-redis.md` (Redis caching) and `user-oauth-mysql.md` (MySQL plus encryption). The remaining three are `device-flow.md` for device authorization, `pkce-implementation.md` for PKCE (Proof Key for Code Exchange) in single-page and mobile apps, and `token-refresh.md` for auto-refresh middleware.